**Q: Writing the app is one thing, but how did a first-timer like Respiro's founder get through Apple's developer process and hook up outside services?**

Kostiantyn Vlasenko had never navigated the Apple Developer Program, so he used Claude to guide him step by step. "When I got stuck, I could just take a screenshot and ask Claude, 'Hey, what should I press here?'" he said in Anthropic's May 1, 2026 profile. He took the same approach with third-party services for Respiro, such as Sentry for logging and Amplitude for analytics. By his own estimate, once he told Claude he had signed in and supplied the API key, "99 percent of the time Claude got it on the first try." The rest of the time he refined and clarified his prompt and got what he wanted within a few more tries.